**How do I install the TRES Finance ERP rule suggestion skill in Claude Code, and can it be for one project only?**

Yes, it can be scoped to a project or to your user. Installing tres-erp-rule-suggestions means copying its `SKILL.md` into a Claude Code skills location, after creating the directory with `mkdir -p`:

```bash
# Project-level
mkdir -p /path/to/project/.claude/skills/erp-rule-suggestions/
cp SKILL.md /path/to/project/.claude/skills/erp-rule-suggestions/

# Or user-level
mkdir -p ~/.claude/skills/erp-rule-suggestions/
cp SKILL.md ~/.claude/skills/erp-rule-suggestions/
```

The first pair of commands puts the skill under the project's `.claude/skills` folder, and the second puts it under `~/.claude/skills` in your home directory. In both cases the target folder is named `erp-rule-suggestions`, without the `tres-` prefix that the skill's own name carries.